Anthropic's published system prompt for Claude Haiku 5.5 is the prompt that the model uses in two places: on claude.ai and in the Claude apps. It appears among the Claude Platform release notes for system prompts. It is a different publication from the Claude Haiku 5.5 system card, which deals with safety evaluations and deployment decisions for the model.